Family-tree conversations at a genealogy company can stay open for weeks. The company buys its Claude API access from a reseller, whose engineer is writing rollout notes before labeling that traffic for the first time and wants to list any side effects.

The label is a `passthrough` user profile ID, sent in the `anthropic-user-profile-id` header for a company that buys API access from you. An open conversation that had no ID and now has one counts as a switch. After a switch to or from a `passthrough` ID, the API can drop the conversation's earlier thinking blocks, the same way it drops thinking blocks from another account, and the reply is then produced without that reasoning.

The notes should tell the genealogy company to expect this in conversations already in progress. It's no reason to hold back: send the ID anyway, and keep it constant afterward.